**Queued jobs are refused while live requests get answers**

Live chat requests in a Claude API application recover from refusals by moving to another model, but jobs processed from a queue end with `refusal` as their `stop_reason`. A likely explanation is that the queued requests were sent with no fallback at all. Setting fallback up in one place doesn't mean that every sender uses it. The usual suspects are a background worker, as here, along with a subagent or a retry handler.